**Do cached tokens count toward Claude Haiku 5.5's higher price tier?**

They do. A mostly cached prompt can still cross 100,000 tokens, because cache reads and cache writes both add to the total for Claude Haiku 5.5 on the Messages API. Beyond that size, the fivefold price covers the whole request, input and output alike, not merely the excess. The remedy is compaction of the long conversation, done between tasks and ahead of the 100,000-token mark.